Nadia keeps a local table of Plugin rollouts for her nonprofit's Claude Enterprise organization. After each change she wants to store the response, and she is looking for an identifier to use as the row's key.

The Plugins API's Set Plugin Installation Setting endpoint returns a `PluginInstallationSetting` object, and that object has no ID. The Plugin's ID together with the target is what addresses it. An example 200 response:

```json
{
  "created_at": "2026-03-14T09:26:53.589793Z",
  "installation_preference": "auto_install",
  "plugin_id": "plugin_01JyHfbRkZvD1gW7oTqXc3Ne",
  "target": {
    "type": "organization"
  },
  "type": "plugin_installation_setting",
  "updated_at": "2026-03-14T09:26:53.589793Z"
}
```

Nadia keys her table on the pair of Plugin ID and target, the same two values that appear in the path `/v1/organizations/plugins/{plugin_id}/installation_settings/{target}`. She stores `installation_preference`, `created_at` and `updated_at` as ordinary columns.